Planning repairs to a Claude API harness that loses reasoning on a preserved-thinking model such as Claude Mythos 5.1 begins with one question per cause: will a single fix end it, or does it keep costing? Causes that a one-off fix ends for good need no ongoing decision. Causes that recur whenever a conversation reaches them call for measurement first. The preserved-thinking migration workflow encodes this split as severity tiers, with 0, 1 and 2 for the one-time group and 3 and 4 for the recurring group.